**Q: My students are experienced, and the AI-assisted header on every draft feels like clutter. I figure a line in my practice-area guide can switch it off in the legal-clinic plugin?**

It can't. According to the `/legal-clinic:build-guide` skill in Anthropic's claude-for-legal repository, the guide "changes posture, not guardrails." Posture here means the pedagogy setting (`assist`, `guide` or `teach`) that controls how much of the work a skill does and how much the student does. Three items are shared-guardrail baselines that a guide cannot make a student skill skip: the AI-assisted header, the confidence flags and the verification prompts. The header on student outputs reads:

```
[AI-ASSISTED DRAFT — requires student analysis and attorney review]
```